A frontend developer glances at the terminal where a refactor is running and finds an unfamiliar line saying that another process asked to be told when this session is next idle. He wonders what added it and what will happen next.

That line comes from an idle notice in Claude Code, a one-time signal that a session on the same machine finished a turn with nothing queued or exited (v2.1.236 or later in both sessions). One of his other sessions subscribed, and the watched session displays the request. When the refactor's turn ends, the asking session shows a line that names the watched session. That line can carry the time the turn finished and a one-line status from it. Should the asking session be idle at that moment, Claude Code starts a new turn there with the notice.